# Design note: a per-session file panel on Microsoft Foundry

**Goal.** An internal tool shows the files that belong to one session. It reads them from List Files (`GET /v1/files`) in the beta Files API, reached through Microsoft Foundry.

**Request.** Foundry serves the endpoint under the resource's own host at `/anthropic/v1/files` and authenticates with an `api-key` header. The tool adds the `scope_id` query parameter, which narrows the results to files associated with one scope. A session ID is such a scope ID, held here in `SESSION_ID`:

```bash
curl "https://$ANTHROPIC_FOUNDRY_RESOURCE.services.ai.azure.com/anthropic/v1/files?scope_id=$SESSION_ID" \
    -H 'anthropic-version: 2026-10-21' \
    -H "api-key: $ANTHROPIC_FOUNDRY_API_KEY"
```

**Why filter on the server.** The alternative is to list everything and inspect each file's `scope` field. That field, a `BetaFileScope`, tells in which context the file was created: `type` is `"session"` and `id` holds the ID of the scoping resource. It is optional and may be null, so client-side grouping needs a branch for unscoped files. Sending `scope_id` avoids fetching unrelated entries.

**Columns.** The panel draws on fields that each metadata object contains:

| Column | Field | Note |
|---|---|---|
| Name | `filename` | Original filename, 1 to 500 characters |
| Format | `mime_type` | 1 to 255 characters |
| Size | `size_bytes` | Bytes |
| Created | `created_at` | RFC 3339 datetime |

Rows are keyed by `id`, stored as a variable-length string because ID format and length may change over time. The `type` field is not displayed, since its value is `"file"` for every row.